Monday morning, a support escalation lead at a video streaming company learns that several outages and warnings came up over the weekend. He wants to review them with Claude before meeting the engineers, and asks which capabilities the monitoring add-on offers for that.

Four tools in the Coralogix plugin for Claude concern incidents and alerts. Two are named for incidents, `list_incidents_v1` and `get_incident_details_v1`, and two for alerts, `get_alert_event_details_v1` and `manage_alerts`. The plugin's marketplace listing states that users can "inspect incidents and alert details" through natural language, so the lead can put his questions in plain words. The same tool list also includes `manage_parsing_rules` and `get_datetime`. All six belong to the 16 tools that the Coralogix plugin lists for exploring and debugging Coralogix observability data, meaning logs, metrics and traces.